**Claims in a Claude-issued identity assertion**

An identity assertion is the signed JWT that Claude presents to a connector's authorization server under Enterprise Managed Auth (Claude Team and Enterprise plans). When Claude issues it, the decoded payload looks like this:

```json
{
  "iss": "https://identity.anthropic.com/issuers/<issuer-id>",
  "sub": "abcdefghijklmnopqrstuvwxyz",
  "email": "alex@example.com",
  "aud": ["https://auth.example.com"],
  "client_id": "your-registered-client-id",
  "resource": "https://mcp.example.com",
  "scope": "read write",
  "aud_tenant": "your-tenant-id",
  "iat": 1790000000,
  "exp": 1790000045,
  "jti": "ABCDEFGHIJKLMNOPQRSTUVWXYZ"
}
```

Here `aud` holds the authorization server's issuer. An assertion issued by the customer's identity provider may omit `email` and `resource` and may use a different lifetime. Both kinds may omit `scope` and `aud_tenant`.